A wine importer's catalog agent can log in to a supplier portal and operates under a carefully chosen permission policy. When it fans a job out to forty helper agents, the developer starts planning a way to hand each helper its own access.

That work is unnecessary with dynamic workflows (in beta) in self-hosted Claude Managed Agents, where an agent writes a script that starts many agents. Each agent that the script defines runs as a thread of the same session and has the tools, credentials and permission policies of the session's agent.

The script has different access: an interpreter keeps it from reaching credentials, files and the network. The helpers, though, can do what the catalog agent can do, so the developer should size that agent's access with all forty in mind.